Citations that come from model knowledge rather than a research tool do not all need the same checking. A stable reference like FTC Act § 5, or Lanham Act § 43(a) as a concept, gets `[settled]`, meaning lower priority though still verified before copy is approved. A particular FTC enforcement action, NAD decision, state UDAP statute, sector rule, platform policy, case holding, threshold or effective date gets `[verify]`, and pinpoint citations get `[verify-pinpoint]`. This three-tier scheme is set out in `marketing-claims-review`, a skill in the product-legal plugin of Anthropic's claude-for-legal repository.